Because the metrics follow what the company itself emphasizes, whether customer count, average revenue per user (ARPU), units or store count, the template's rows are generic:

```
                        Q[X-3]  Q[X-2]  Q[X-1]  Q[X]    YoY Chg  Our Est  Var
[Metric 1]              XXX     XXX     XXX     XXX     +X%      XXX      +X%
```

Four quarters appear with year-over-year change, the firm's estimate and the variance. This Key Operating Metrics table sits on a single page that also covers expectations, trends and outlook: Business Metrics, in the earnings-analysis skill's report template from Anthropic's anthropics/financial-services repository.